For a travel itinerary agent built on the Claude API, a developer is filling in a savings table using per-model numbers remembered from an earlier project. The agent's token breakdown is fresh, but those numbers are not.

Sizing a cost lever, a change such as prompt caching or a different effort level, combines two inputs. One is the app's spend components, measured or estimated. The other is the measured expectations quantified on Anthropic's Cost Optimization page. Per-model figures change with each model release, so any such figure should come from a copy of that page fetched for the review.

If the fetch fails, the developer carries the savings ceiling (the most the lever could save) as a relative bucket such as "largest", "medium" or "small". The published results are also directional and not guarantees, so validation on the itinerary agent itself is what confirms a number.